**Q: I'm new to memory stores on Amazon Bedrock and am mapping out a small client. What can I actually do with a store's memory versions through the Claude API?**

The beta Memory Versions API for Amazon Bedrock offers three operations. You can list a store's versions with a GET, retrieve one version with a GET, and redact one version with a POST. All three sit under `/anthropic/v1/memory_stores/{memory_store_id}/memory_versions`:

```
GET  /anthropic/v1/memory_stores/{memory_store_id}/memory_versions
GET  /anthropic/v1/memory_stores/{memory_store_id}/memory_versions/{memory_version_id}
POST /anthropic/v1/memory_stores/{memory_store_id}/memory_versions/{memory_version_id}/redact
```

Listing uses the base path as it is. Retrieving appends the version's ID, and redacting appends the version's ID followed by `/redact`. Your client can therefore build one base path from the memory store ID and extend it for the other two calls.